A platform lead updates the company's Claude Code policy on the server and wants no developer to begin working on yesterday's copy. If the current policy can't be downloaded, he would prefer the tool not start.

The managed setting `forceRemoteSettingsRefresh` does this. It is a Boolean that defaults to `false`. When it is `true`, Claude Code blocks CLI startup until it has freshly fetched server-managed settings, and it exits if the fetch fails instead of continuing with cached settings or none.

```json
{
  "forceRemoteSettingsRefresh": true
}
```

Two cases fall outside the block. A session that doesn't fetch server-managed settings starts without waiting. The `claude auth` subcommands are also exempt, so a developer whose expired credentials caused the failed fetch can still re-authenticate.